**Q: How does the thesis-tracker skill keep tabs on upcoming events like earnings dates? And what counts as one?**

It calls them catalysts. The thesis-tracker skill, part of the equity-research plugin in Anthropic's anthropics/financial-services repository, defines catalysts as upcoming events that could prove or disprove an investment thesis. Its examples are earnings, product launches and regulatory decisions.

Catalysts are first listed when a new thesis is defined. Step 4 of the workflow then tracks them in a catalyst calendar, a table with four columns: Date, Event, Expected Impact and Notes. The skill supplies the table as an empty template:

```markdown
| Date | Event | Expected Impact | Notes |
|---|---|---|---|
| | | | |
```